Some parts of Anthropic's beta Rust SDK for the Claude API are optional: the mock client for tests, the cloud platform clients and Admin API support, among others. A project that needs one of them switches it on by passing the `--features` flag when adding the `anthropic` crate. For the mock client, the command reads:

```bash
cargo add anthropic --features test-util
```

These switches are called Cargo features, and the general form is `cargo add anthropic --features <feature>`.